Just 250 malicious documents are enough to backdoor large language models of 600 million to 13 billion parameters, a result that the guide "Zero Trust for AI Agents" credits to Anthropic research. Safety training, including RLHF (reinforcement learning from human feedback) and supervised fine-tuning, does not remove such backdoors, the Anthropic guide says. It uses the finding to illustrate model supply chain risks, a category that includes compromised fine-tuning data and poisoned weights whose backdoors last through deployment.